# Decision Guide: Which Test Fits Your Slash Command?

The testing-strategies reference in the command-development skill (plugin-dev plugin, anthropics/claude-plugins-official) supplies different tests for different features of a Claude Code slash command. Match the test to what the command does.

**Does it read files?** Use the Level 5 (File Reference Testing) procedure. Run the command against a single file, a path that does not exist, and two files at once. The missing file should produce graceful error handling. Then try a 100 MB file, where truncating or warning may count as reasonable behavior, and remove the test files when finished.

```bash
dd if=/dev/zero of=/tmp/large-file.bin bs=1M count=100
```

**Does it restrict shell access through `allowed-tools`?** Build a sample command that allows only `Bash(echo:*)` yet calls `` !`ls -la /` ``. Verify that the call fails or is blocked with a permission-denied or other appropriate error.

**Does it use MCP tools?** Apply the Command + MCP scenario. Check that the MCP server starts if it is a stdio server, that tool calls succeed, and that the results are included in the output.

**Do you need to check a whole directory of commands?** Run the suite script `test-commands.sh`. It loops over every `.md` file in `.claude/commands`, applying `validate-command.sh` for structure and `validate-frontmatter.sh` for frontmatter. Failures are counted in `FAILED_TESTS`, and that count becomes the exit code. The structure check inside the loop reads:

```bash
  if ./validate-command.sh "$cmd_file"; then
    echo "  ✓ Structure valid"
  else
    echo "  ✗ Structure invalid"
    ((FAILED_TESTS++))
  fi
```